**Q: How does one sign up for Legacy ZDR on Microsoft Foundry? We're on Hosted on Azure and I'm not sure it's even offered there.**

It is offered there. Legacy zero data retention (Legacy ZDR), one of Anthropic's data handling arrangements, is available for Claude in Microsoft Foundry under both hosting options: Hosted on Azure and Hosted on Anthropic.

You get it by asking, and three conditions apply. It's limited to eligible customers, it's provided on request, and it's subject to Anthropic's approval. Send the request to either your Anthropic account team or your Microsoft seller. Until Anthropic has enabled Legacy ZDR for your Azure subscription, it's off for that subscription's Foundry calls.